A short closing sequence in the math-proof siege skill rests on one worker's check of the draft proof, and that check may come back without an answer. The wave gets its single re-run first. Should the file r3_verify.answer.md still be absent from the run directory afterwards, `/math-proof:siege` leaves the SHORT tail and continues as the FULL tail, picking up at the select step. The switch is noted with the words "tail: short, then full — no verify answer".